**From a count of mismatches to dollars and changes**

Tomás, a planning manager at an online retailer, reported "eleven staffing mismatches" to his CFO and got a shrug. Several were also the same items his team had already chased the month before.

Two additions improve a headcount reconciliation draft in Claude Cowork. A "break" here is a difference among the roster, the plan, and payroll. To attach money to each one, he asks:

```
Show the loaded-cost impact of each break
```

That turns a count into a number leadership reacts to. To narrow his follow-up work, he adds:

```
compare to last month's recon and highlight new breaks
```

"Recon" is short for reconciliation. With new breaks highlighted, Tomás chases only what moved since the last close.